**Did OffDeal's context overflow errors really disappear once it moved to the Claude Agent SDK?**

Yes, by the firm's account in Anthropic's case study. Failed API calls from context overflow, which happen when a request holds more tokens than the model's limit allows, had been a persistent source of broken workflows at the investment bank OffDeal. After the move to the Claude Agent SDK, whose built-in context management includes subagent orchestration and automatic compaction, those failures dropped to zero overnight. CEO and founder Ori Eldarov said: "We basically never ran out of tokens after that. We just stopped getting that error."